# Code review: a multi-tenant service on the TypeScript Agent SDK

The change under review runs every tenant's request from one shared host with the Claude Agent SDK:

```typescript
import { query } from "@anthropic-ai/claude-agent-sdk";

for await (const message of query({
  prompt: "Help me refactor the auth module",
  options: {
    mcpServers: {},
    allowedTools: ["Read", "Edit", "Bash"]
  }
})) {
  if (message.type === "result" && message.subtype === "success") {
    console.log(`\nResult: ${message.result}`);
  }
}
```

**Blocking: default options do not isolate tenants.** An SDK process can pick up host-level configuration and per-directory memory whatever `settingSources` holds. Give each tenant its own filesystem.

**Blocking: add `settingSources: []`.** This option selects which filesystem settings load, and the empty array disables user, project, and local settings. It leaves managed policy settings and the global `~/.claude.json` config readable, so it is only one part of the fix.

**Blocking: turn off auto memory.** Notes under `~/.claude/projects/<project>/memory/` enter the system prompt at session start, even with an empty source list. Set `CLAUDE_CODE_DISABLE_AUTO_MEMORY=1` in `env`.

**`mcpServers: {}` does not suppress claude.ai MCP connectors.** They load when the session authenticates with a claude.ai login, though not when `CLAUDE_CODE_OAUTH_TOKEN` holds a token from `claude setup-token`. Use `strictMcpConfig: true`, `disableClaudeAiConnectors: true` in settings, or `ENABLE_CLAUDEAI_MCP_SERVERS=false` in `env`.

**Note, with no code change possible: server-managed settings remain.** On an eligible configuration they are fetched when the session uses a qualifying credential, for example an organization OAuth login, a directly configured API key, or a `user_oauth` Anthropic profile. Separate filesystems do not remove them and the SDK cannot disable them. An Owner in the Claude organization controls them.